**Q: Can we put Enterprise Frontier Safeguards behind the product we sell, starting this week?**

Only with two approvals from Anthropic. First, Enterprise Frontier Safeguards (EFS), a beta offering on Claude Platform, is limited to eligible organizations. If Anthropic hasn't approved yours, you need to apply before anything else. Second, EFS is for your organization's internal use only, unless Anthropic approves your company to offer EFS to your customers. Being eligible for EFS therefore doesn't by itself cover the product you sell.

Check one more blocker before you plan the rollout: an organization that has HIPAA readiness turned on can't get EFS at all.